To learn a person's name through signing in with Claude, a beta feature, an app requests `profile`, and to learn the email address it requests `email`. Both details arrive in the ID token, the token identifying who signed in, and each of those scopes requires `openid`, which is the scope that produces it. Together with `offline_access`, these make up the four sign-in scopes, available to either client type.